Launch is two days away for a city-tour itinerary app that calls Claude Opus 5.6 on Claude Models on Google Cloud (Google managed). The developer treats the existence of the company's safety-data bucket as proof that nothing is retained.

The bucket proves nothing for this model on this platform. On Claude Models on Google Cloud (Google managed), Enterprise Frontier Safeguards (EFS), the beta Zero Data Retention (ZDR) offering, might not write Claude Opus 5.6 data to the customer's bucket. Eligible customers there can also qualify for ZDR on Claude Opus 5.6 without having a bucket.

Before relying on ZDR, the developer should ask the company's Anthropic account team to confirm it for Claude Opus 5.6, and that step applies with a bucket too. Unless the organization qualifies for ZDR, Claude Opus 5.6 requires 30-day data retention.